Once a hundred people have seen a wrong price in a public post, it cannot be quietly corrected. Prices also change between sessions, and a content calendar lives a long time, so a figure carried over from an earlier run is routinely stale. Claude therefore pulls Shopify's `variants[].price` anew for each post that states a number, and when the connector supplies none, it reports the price as unavailable and asks. The rule is part of Anthropic's social-content-engine skill in the small-business plugin.